Hana, a university student, has an idea for an app that helps study groups who meet on Zoom. She has loaded the Zoom Plugin into Claude Code, sees several skills, and cannot tell which one to open first.

She should begin with `skills/start/SKILL.md`. Among the Zoom Plugin's primary entry skills, that file is the default routing entry point, so it suits someone who has not yet worked out whether the task is planning, authentication, building or debugging. The plugin, published in the anthropics/knowledge-work-plugins repository, exposes it as a slash workflow:

```
/start
```

The plugin's README describes `/start` as starting with a Zoom app idea and getting routed to the right product and build path. Hana can bring her study-group idea to it as it stands.